**Keeping information at chunk boundaries**

Splitting a document into equal-length chunks for Retrieval Augmented Generation (RAG), known as size-based chunking, can strip away context where one chunk ends and the next begins. A fix is to widen every chunk so it also carries a few characters from the chunks beside it. Some text then appears more than once, a cost that the better context usually justifies. Claude Academy's "Claude with Amazon Bedrock" course calls this an overlap strategy.